A weather data service exposes a tool that fetches raw sensor readings, and the developer intends it for use by scripts that crunch the numbers in a sandbox. So far she has relied on a prompt line asking Claude not to call it by hand. The Claude API expresses that intent in the tool definition through `allowed_callers`, the array restricting which callers can call a tool.

When the property is omitted, the default is `"direct"`, meaning the model can call the tool in a `tool_use` block. Supplying the array without `"direct"` guides Claude to call the tool only from within code execution:

```json
"allowed_callers": ["code_execution_20260120"]
```

That value covers code running in a `code_execution_20260120` or later sandbox. To see which route a call took, she reads the `caller` field on the response's `tool_use` block.